Diego drives a delivery van in Monterrey and has little patience for long setups. He would like Claude to answer questions about his money, but he wants to choose what it sees and be able to stop later. The Belvo MCP connector, listed in the Claude marketplace, lets Claude use a person's own financial information after two steps. First, Diego adds Belvo as a connector in Claude. Second, he links his first data source, which in Mexico means SAT or IMSS records. Belvo's listing says this takes minutes: "Connect in minutes: add Belvo and link your first source." On the question of choice, the listing states, "You're in control: you decide what to connect and can disconnect anytime." Diego picks which records to link, and he can disconnect whenever he likes.